An administrator runs nightly browser jobs with Claude on a shared machine. He worries that a request to pause for a very long time could hold a worker, and he assumes the library rejects unreasonable numbers.

For the beta browser toolset (`browser_toolset_20260801`), the Anthropic Python SDK checks the types in a member tool's `input`, not the values. A correctly typed but huge `duration` reaches his driver. The driver should raise `ToolError` when the `duration` of `wait` or `hold_key` is longer than it supports:

```py
from anthropic.tools import ToolError

def wait(self, context, input):
    if input.duration > MAX_DURATION:
        raise ToolError("That duration is longer than this browser supports.")
    ...
```

`MAX_DURATION` is a limit that he chooses, and `hold_key` needs the same check. The model reads the error text and the run continues, so a short fixed phrase is the right message.